# Planning Ahead of Approval: Using Claude Fable 5.1 Numbers for Claude Mythos 5.1

A security research firm has applied to Anthropic's Cyber Verification Program and wants to design its log-analysis tool while it waits. It can do so because Claude Mythos 5.1 offers the same capabilities as Claude Fable 5.1 and shares its specifications and pricing. The difference between them is eligibility: Claude Mythos 5.1 is limited to organizations verified through Anthropic's verification programs. Applying to the program that matches the use case is one route, and contacting an Anthropic, AWS or Google Cloud account team is the other.

**Input size.** The firm plans around the Claude Fable 5.1 context window of 1M tokens. Logs are easier to measure in characters than in words, and the current tokenizer, which arrived with Claude Opus 4.7, fits roughly 2.5M Unicode characters or 555k words into 1M tokens. By that rough ratio, a 1.5M-character log export uses about 600k tokens. For the written incident reports, the firm avoids the older estimate of about 750k words per 1M tokens, which describes models released before that tokenizer. Another rough guide equates 200k tokens with about 150k words.

**Reasoning control.** The design has no field for a thinking token budget. Manual budgets set through `budget_tokens`, known as extended thinking, are a feature of earlier models. Claude Fable 5.1 supports only adaptive thinking, which is always on and lets the model judge how much thought a task needs. The tool's settings screen exposes `effort` instead, since that parameter steers thinking depth.

**Prices.** The cost model uses the shared base rates of $10 per million input tokens and $50 per million output tokens.